**One of our Claude projects vanished from view. How can I tell from the Compliance API whether it was archived, deleted, or just had its sharing changed?**

Each possibility has its own activity type in `GET /v1/compliance/activities`. The lifecycle events for a Claude project are:

- `claude_project_created`: the project was created.
- `claude_project_archived`: the project was archived.
- `claude_project_deleted`: the project was deleted.
- `claude_project_reported`: the project was reported.
- `claude_project_sharing_updated`: the project's sharing settings were updated.

For your case, request the archived, deleted and sharing types through `activity_types[]` and see which one was recorded for the project.